**`url` without a command in `.claude/launch.json`**

An entry in `.claude/launch.json` that sets `url` and no command tells the Claude Desktop Code tab to preview a server that is already running. Claude attaches the preview to that server instead of starting one. The entry below has only a name and an address, with neither `runtimeExecutable` nor `program`, the fields that would otherwise launch a process:

```json
{
  "version": "0.0.1",
  "configurations": [
    {
      "name": "my-app",
      "url": "https://app.localhost:3000"
    }
  ]
}
```